**Question:** If the advisor runs out of room halfway through its advice, how would my code find out? And does the main model know it got a cut-off answer?

**Answer:** Both are informed. With the advisor tool (`advisor_20260301`) in Claude's beta Messages API, `max_tokens` caps the advisor's thinking plus text per call. When the advisor hits that cap, the returned `advisor_result` or `advisor_redacted_result` block carries `stop_reason='max_tokens'`, which your code can check.

The worker model, meaning the model that receives the advice, gets its own signal: a truncation note is appended to the advice text it sees. In redacted mode that note sits inside the encrypted blob, so check `stop_reason` on the `advisor_redacted_result` block to detect truncation there.